A 30-second gap between calendar rows is the quota protection used during Canva design generation: rows go in sequence, while each row's candidates are requested in parallel. A second quota error ends automatic retrying, and the owner is asked what to do next. A failed candidate is redone alone, leaving the rest of its row untouched. These rules govern Stage 3 of canva-creator, a skill within Anthropic's small-business plugin.